Unresolved matters are recorded in two places when an agent in the Clinical Trial Forecast skill updates a report section's synthesis. The synthesis itself closes with a heading called "Open questions", whose entries are to be specific. The agent also returns `open_questions`, a list of strings, as one of its two outputs, alongside `synthesis_markdown`. The closing heading and both return values are specified by the integrator prompt, `clinical-trial-forecast/prompts/integrator.md` in Anthropic's GitHub repository anthropics/life-sciences.